**The stream closed and no error appeared**

Several minutes without an event can be enough for the server to end a Claude Managed Agents (beta) event stream silently, and streams can also simply drop. A client for a session with async tools has to handle both cases by reconnecting to the session. Preparation comes earlier: save a call's ID ahead of running it, save its result ahead of sending it, and keep both in storage that survives the client.